**`worktree.sparsePaths` and the shared `.git/config`**

Using `worktree.sparsePaths` in Claude Code has a side effect on the repository's git configuration. The setting creates sparse worktrees, which check out only the listed directories plus root-level files through git sparse-checkout. For as long as such a worktree exists, git enables `extensions.worktreeConfig` in the repository's shared `.git/config` file.

```json
{
  "worktree": {
    "sparsePaths": [".claude", "packages/my-app", "shared/utils"]
  }
}
```